**How the agent offers a clickable next step**

Suppose the agent in the Claude Agent SDK email-agent demo notices an overdue invoice and wants to offer a one-click reminder. It writes its reply text and attaches one or more action instances, each a template with its parameters filled in. Rendering them as buttons happens automatically. In the demo's Actions Specification (v2), the text lives in `content`, the instances live in `actions` metadata beside it, and the part of the backend that handles them is the `Session` class.

```typescript
{
  content: "...",                      // reply text
  actions: [ /* action instances */ ]  // handled by the backend Session class
}
```